**Getting a lost tone rule back after summarizing**

A writing assistant told Claude mid-conversation to keep replies formal, and that message was later folded into a summary by on-demand compaction (Messages API, beta header `compact-2026-09-04`, select models). To make the rule apply again, the application waits for the user's next new turn, states the rule once more directly after that `user` message, and never removes it from the history afterward. An effort level that was lost the same way comes back by the same route. The restated setting travels in a `role: "system"` message.